**Which endpoint do the ZDR and HIPAA exclusions for MCP tunnels cover?**

Neither zero data retention (ZDR) nor HIPAA eligibility is available for MCP tunnels, the Claude Platform research preview that lets Claude call Model Context Protocol (MCP) servers on a private network. When mapping those two "Not eligible" entries to a concrete API path, there is a single applicable endpoint listed for the feature, and that path is `/v1/tunnels`.